**Resource methods in the MCP Inspector CLI**

`resources/list` and `resources/templates/list` run without companion flags in the MCP Inspector CLI client. `resources/read` requires `--uri`. `resources/directory/read` requires `--uri` as well and returns one page at a time; the next page comes from passing the previous page's `nextCursor` back through the optional `--cursor` flag. Angle brackets below mark values to fill in.

```bash
mcp-inspector --cli node build/index.js --method resources/read --uri <uri>
mcp-inspector --cli node build/index.js --method resources/directory/read --uri <uri> --cursor <nextCursor>
```